Which Secret is each gateway pod really using after you switch a Claude Enterprise MCP tunnel on Helm to a new, self-stored connect token? Ask Kubernetes before removing the old one:

```bash
kubectl -n mcp-tunnel get pods -l app.kubernetes.io/instance=mcp-tunnel,app.kubernetes.io/component=gateway \
  -o jsonpath='{..env[?(@.name=="TUNNEL_TOKEN")].valueFrom.secretKeyRef.name}'
```

The passing result is the new Secret's name with nothing else beside it, and any other output means you don't continue yet. The command assumes the install name `mcp-tunnel`. It works by reading the Secret reference on the pods' `TUNNEL_TOKEN` environment variable.